**New to this: my Claude Code sessions need a couple of S3 buckets through our self-hosted Agent Proxy. How do I scope that access?**

Scope it in three places. First, in the proxy's secrets file entry that has `identity: aws_credentials`, list the S3 host that belongs to each bucket. The proxy signs requests only for that entry's `allowed_hosts`, and those have to be exact hosts. Second, in the permissions of the proxy's AWS identity, grant S3 access bucket by bucket and prefix by prefix. Third, leave S3 Block Public Access turned on. After you add or change the entry, restart the proxy.